The managing partner of a small accountancy firm begins each week with the same worries: whose books are in poor shape, who owes tax, which debts are getting old, and whether the staff have room for more work. She wants to ask these questions in one place without any risk of changing the books.

The Dext connector, listed on the Claude marketplace, is meant for accounting and bookkeeping firms in her position. It lets users ask Claude about client data health, VAT and Corporation Tax (CT) positions, aged debt, workflow and team capacity. A question can concern one client or the firm's whole portfolio. The connector is read-only, so it looks records up without altering them. She adds it from its marketplace page with the "Add to Claude" link, and her firm needs a Dext practice account.